The iOS Simulator pane in Claude Code Desktop (public beta on macOS) opens an Apple TV or Apple Vision Pro simulator when you tell Claude which simulator to use while asking it to run your app. This prompt builds a tvOS app and checks it on an Apple TV:

```text
Build the app, run it on the Apple TV simulator, and check the settings screen.
```

The pane's own controls also work with these devices: you can switch to one, save screenshots and recordings of it, and detach it. Both device types require Claude Desktop v18.35363.0 or later.